`mcp__claude_ai_Apollo_MCP__apollo_emailer_campaigns_search` is the Apollo MCP tool that the Apollo plugin's `sequence-load` skill uses to find the outreach sequence a user named. The skill sets `q_name` to the sequence name taken from the input. When the search returns no match or multiple matches, the skill tells Claude to show all available sequences in a table and ask the user to pick one. The table has these columns:

```
| Name | ID | Status |
```